**Do I have to write my own interfaces for Claude API requests and responses, or does the TypeScript SDK ship them?**

They ship with the package. The Anthropic TypeScript SDK defines types for every request parameter and every response field. For a Messages call, annotate the input with `Anthropic.MessageCreateParams` and the result with `Anthropic.Message`:

```typescript
const client = new Anthropic();

const params: Anthropic.MessageCreateParams = {
  max_tokens: 1024,
  messages: [{ role: "user", content: "Hello, Claude" }],
  model: "claude-opus-5-6"
};
const message: Anthropic.Message = await client.messages.create(params);
```

You also get reference text while you code. Methods, request parameters and response fields in the Anthropic TypeScript SDK each carry a docstring, and most modern editors display it when you hover over the name.